An agency builds the same garden-center chat assistant for several retail clients, and each client reaches Claude through a different platform. The lead developer wants replies to appear as they are written in every build, and needs to know where that is offered and which header value goes in the shared configuration.

The feature is event deltas in Claude Managed Agents, which renders the agent's response text as a live preview during generation. It is in beta on four platforms:

- Claude API
- Amazon Bedrock
- Claude Platform on AWS
- Claude Models on Google Cloud (Anthropic managed)

The status is beta on each of them, and the beta header is `managed-agents-2026-04-01`. The header alone does not turn previews on. Each stream connection also opts in with the `event_deltas[]` query parameter, using `agent.message` for response text.